**Q: I'm estimating spend for a job that feeds whole codebases to Claude Haiku 5.5 with US-only inference. For the really long prompts, which price do I multiply by 1.1?**

**A:** Multiply the long-context price. Claude Haiku 5.5 has higher prices for prompts over 100,000 tokens, and the 1.1x multiplier for US-only inference (`inference_geo: "us"` on a Claude API request) applies to those higher prices as well. A prompt above the 100,000-token mark sent with `"us"` therefore costs 1.1 times the long-context rate, not 1.1 times the rate for shorter prompts.

The multiplier covers input tokens, output tokens, cache writes and cache reads. Requests sent with `inference_geo: "global"` don't carry it.